# Toolsets on a Claude Managed Agent: a Java reading

An agent in Claude Managed Agents (beta) holds a model and its tools. In the Anthropic Java SDK, both are set on `AgentCreateParams.builder()`, and each toolset enters through its own `.addTool(...)` call. One agent can therefore have the agent toolset, `BetaManagedAgentsAgentToolset20260401Params`, together with an MCP toolset, which supplies the tools of an MCP server.

```java
import com.anthropic.models.beta.agents.BetaManagedAgentsMcpToolsetParams;
import com.anthropic.models.beta.agents.BetaManagedAgentsUrlMcpServerParams;

var agent = client.beta().agents().create(AgentCreateParams.builder()
    .name("Issue Triage")
    .model(BetaManagedAgentsModel.of("claude-opus-5-6"))
    .addMcpServer(BetaManagedAgentsUrlMcpServerParams.builder()
        .name("github")
        .url("https://api.githubcopilot.com/mcp/")
        .build())
    .addTool(BetaManagedAgentsAgentToolset20260401Params.builder()
        .defaultConfig(BetaManagedAgentsAgentToolsetDefaultConfigParams.builder()
            .permissionPolicy(BetaManagedAgentsAutoPolicy.builder().build())
            .build())
        .addConfig(BetaManagedAgentsWebFetchToolConfigParams.builder().enabled(false).build())
        .addConfig(BetaManagedAgentsWebSearchToolConfigParams.builder().enabled(false).build())
        .build())
    .addTool(BetaManagedAgentsMcpToolsetParams.builder()
        .mcpServerName("github")
        .build())
    .build());
```

MCP support takes two steps. The `addMcpServer` call declares the server with a name and a URL, using `BetaManagedAgentsUrlMcpServerParams` from `com.anthropic.models.beta.agents`. The MCP toolset then gives the agent that server's tools. A string links the two: `mcpServerName` matches the `name` of the declaration, which is `"github"` in both places above.

Configuration of the agent toolset happens at two levels. `defaultConfig` sets the default permission policy, here `BetaManagedAgentsAutoPolicy`. Each `addConfig` call addresses a single tool, and the two shown switch off web fetch and web search with `enabled(false)`. Those web tools should be enabled only when the job as described needs the web.

The model, `claude-opus-5-6` in this example, is passed through `BetaManagedAgentsModel.of(...)`.